Before assigning a recorded session to new hires, a training coordinator at a professional services firm has to check what it teaches. His colleagues keep asking how other teams improve results for clients, how to replace an old system completely, and whether one tool handles long projects differently from another.

Anthropic's on-demand webinar "Claude Code for Service Delivery," featuring Boris Cherny, lists three things that viewers will learn, and they line up with those questions:

- How the best delivery teams are using Claude Code to transform client outcomes.
- How to deliver full legacy modernizations with Claude Code.
- What is different about Claude Code's approach to long-horizon, complex migrations compared with other tools.

The coordinator can copy these three topics into his training plan as the session's stated learning goals.